**Stepping away during a long migration**

Lukas has a long migration across hundreds of files and doesn't want to sit at his desk approving every edit and command. He would like to start Claude Code and get on with other work.

Auto mode is the permission mode for hands-off work. A classifier model reviews actions in his place, so actions run with background safety checks and he isn't prompted for each one.

```bash
claude --permission-mode auto
```

With Claude Code v2.1.283 or later, this is also the built-in starting mode for interactive terminal and VS Code sessions. Auto mode needs no isolation, although a sandbox or container adds defense in depth.

Two conditions apply. Auto mode requires a supported model, and Lukas's organization can turn it off. When it isn't available, the session starts in Manual mode, where Claude asks him before most actions.